**Q: I thought Claude Code was terminal-only. My team mostly lives in an IDE, so is it useless for us?**

No, the terminal is only one of the places where Claude Code runs. For IDE users, Claude Code is available in VS Code and in JetBrains IDEs. Outside the editor, you can use it on the web at claude.ai/code or as a desktop app. It also works in CI/CD (continuous integration and delivery pipelines) with GitHub Actions and with GitLab.

A team that works in an editor all day can therefore use Claude Code in VS Code or a JetBrains IDE, while someone who prefers a browser can open claude.ai/code instead.